**An advisor setting that suits both recent Sonnet executors**

To run two recent Sonnet executors (request models) against one advisor definition in the Claude API's beta advisor tool, choose from their overlap: Claude Sonnet 5.6, Claude Opus 5, 5.5 or 5.6 (which requires data retention), or a Fable or Mythos model at 5, 5.1 or 5.2. A Claude Sonnet 5.5 advisor falls outside that overlap, because the older executor takes it and the newer one does not. Opus 4.6, 4.7 and 4.8, Sonnet 5 and Sonnet 4.6 advisors draw a 400 from the older one. The older executor is `claude-sonnet-5-5`, and the newer is `claude-sonnet-5-6`.